**Q: I already know which Accor hotel I want. Doesn't the ALL Accor plugin for Claude force me to run a general search first?**

No, you can ask for the property directly. The Claude marketplace listing for ALL Accor, a plugin for searching and booking Accor hotels, covers this case in its own words: "Looking for a specific hotel? Just name it. See which rooms are available for your dates." Give the hotel's name and you can see which of its rooms are open for the dates of your stay. One of the three tools that the plugin lists is called `search_hotel_by_name`.